An engineering manager was writing up which sample agent his team had deployed on Daytona, and he needed to state what it is called, what it is for and which model runs it. The team had used the webhook-demo agent from anthropics/claude-quickstarts, whose frontmatter in `agents/webhook-demo.md` answers all three questions:

```yaml
name: Self-hosted sandbox demo (webhook providers)
description: A general assistant whose tools run in a sandbox you host on a cloud provider
model: claude-opus-5-5
```

The agent is named "Self-hosted sandbox demo (webhook providers)" and uses the model `claude-opus-5-5`. Its description calls it "A general assistant whose tools run in a sandbox you host on a cloud provider". These values reach the platform as the agent's configuration when `ant apply` is run on the file.